Code that displays the dollar cost of a Claude Managed Agents (beta) session has to parse a string and divide by 100, because the amount is reported as whole cents in string form. An amount of `"187"` with the currency code `"USD"` works out to $1.87. The figure is cumulative and reflects public list rates. It is returned as `list_cost` within the session's `usage` object.